Oluwaseun keeps a dozen projects in one large repository and needs an agent to review only the folder holding a C configuration parser that his team owns. So far he has been pasting that folder's full path into every prompt.

The Claude Agent SDK has an option for this: `cwd` on `ClaudeAgentOptions` points the agent at the directory it should work in. The Claude Cookbook's vulnerability detection agent (Python, `claude-opus-4-7`) uses `cwd=str(TARGET_DIR)` to aim at the source tree under analysis. For Oluwaseun's folder:

```python
TARGET_DIR = Path("config_parser")
options = ClaudeAgentOptions(
    model="claude-opus-4-7",
    cwd=str(TARGET_DIR),
    system_prompt={"type": "preset", "preset": "claude_code", "append": ENGAGEMENT_CONTEXT},
    allowed_tools=["Read", "Grep", "Glob"],
    disallowed_tools=["Bash"],
)
```

`ENGAGEMENT_CONTEXT` is text describing the assessment's scope. The preset keeps Claude Code's default system prompt, which already tells the agent its working directory, so the agent never has to guess its own location.